**Most images from our MCP tool reach Claude fine, but a few vanish, like tiny icons and an animated GIF. GIF is supposed to be OK, isn't it?**

GIF is among the listed formats, but animation is a separate reason for omission. Even with the `mcp-client-2026-11-21` header, the MCP connector (beta, Messages API) can leave out a tool's image because of the image itself. That can happen when an image is animated, when it's very small, or when its format is something other than JPEG, PNG, GIF or WebP. It can also happen when the images are too large or there are too many of them.

Your animated GIF and tiny icons match the first two cases. When an image is omitted, you and Claude get a `text` block in its place and the response continues.